An email address won't get you into the Anthropic organization that belongs to Claude Models on Google Cloud (Anthropic managed), because this offering has no email sign-in for the organization. The way in starts from Google Cloud instead. Go to the Claude page in the Google Cloud console and click the button labeled **Open Claude Console**.